# How to give a vertical its own components in the commerce-agents merchant agent

This guide covers the presentation components of the reference merchant agent in Anthropic's anthropics/commerce-agents repository, and how a vertical adds to them. A vertical here means a deployment for a particular kind of business, such as a store, property, subscriber base or venue.

**1. Start from the built-in set.** Four components ship in `merchant_agent/enrichment.py` (under `merchant-agent/core/`):

- `present_metrics`
- `present_digest`
- `present_change_preview`
- `present_suggestions`

Check whether one of these already shows what the operator needs.

**2. Add anything missing as an extension.** A vertical contributes its own components as extensions. The commerce-ui-tools skill of the commerce-builder plugin covers how this works. The repository's examples add three components in this way: `present_occupancy_calendar`, `present_plan_mix` and `present_event_pacing`.

**3. Keep approval out of the chips.** The merchant agent stages every write and leaves live state untouched until `apply_change` runs. Host approval is the arrangement in which `apply_change` succeeds only for a change id in `MerchantSessionState.approved_change_ids`, which only host code writes. The setting `require_host_approval` controls it and defaults to `True`. While host approval is in force, the agent's prompt says that no chip approves or applies a change. Showing the preview card marks nothing approved either, so the operator approves through one of the host's surfaces, such as the portal's `/changes/{change_id}/apply` route in `examples/demo_common/merchant.py`.